Although Google Cloud handles access and billing for Claude Models on Google Cloud (Anthropic managed), the party that manages its rate limits is Anthropic. There is also a ceiling on growth speed: the token usage of your Anthropic organization on a given model can only climb so quickly. The caps on that speed are called ramp limits, and this offering is subject to them as well.